While reviewing a colleague's launch plan for a document-drafting agent, an architect named Rafael asks a question nobody has answered yet: can the team decide where in the world the model's requests are processed?

Claude Managed Agents supports this through inference geography pinning, set with `inference_geo`. Inference means the model requests that an agent makes as it works, and pinning has them run in a specific region. The feature is meant for residency, and the time to use it is when compliance requires model requests to run in a particular region.

Rafael notes `inference_geo` in the plan as the control to apply if such a requirement covers the product. It is one of five production pieces for Managed Agents, next to MCP (Model Context Protocol) toolsets, vaults for per-user credentials, webhooks and resource lifecycle verbs.